**Work gave me a Windows laptop, and the `ant` install one-liner looks like a Unix thing. How do I get the Claude API CLI running, and is there a gotcha?**

On Windows you can install the `ant` CLI inside Windows Subsystem for Linux (WSL). Open a WSL shell and run the curl install command there:

```bash
curl -fsSL https://platform.claude.com/install/ant.sh | sh
```

The gotcha concerns sign-in. If you sign in with the CLI inside WSL, for example with `ant auth login`, run your code inside WSL too, so that the code finds your sign-in. Plan for the login and the program that depends on it to share the WSL environment.